A food-delivery company likes the shell prototype of its order-tracking agent, and an engineer is asked whether it can ship as written. In production the agent will call the company's own tools, and connections will sometimes drop.

The prototype is the Anthropic CLI's stream-and-send loop: open `ant beta:sessions:events stream`, post with `ant beta:sessions:events send`, and print events from the Claude Managed Agents session. That loop suits interactive exploration and demos.

Application code should use the SDK when it has to do any of these:

- react to `agent.tool_use` or `agent.custom_tool_use` events
- reconnect after a drop
- deduplicate streamed events against `events.list`

The typical SDK calls are `sessions.create()`, `events.stream()` and `events.send()`. Both tools hit the same API, so the engineer can keep `ant` for defining, configuring and debugging agents while the application drives sessions.